**Q: I want to win back customers who've gone quiet, with a series of emails instead of one blast. What in Claude's Marketing plugin handles that?**

A: The /email-sequence command covers it. In the Marketing plugin for Claude, it designs and drafts multi-email sequences, and win-back is one of the sequence types it is meant for, along with onboarding, lead nurture and re-engagement. The output has five parts. You get the full copy of the emails and their timing. You also get branching logic for the different paths through the sequence, exit conditions that define when a recipient leaves it, and performance benchmarks. For a standalone email newsletter, the plugin's /draft-content command is the match.